Kenji cloned the Claude Agent SDK for Python repository to tweak the example code that saves transcripts to Redis. When he runs pytest, the related tests show as skipped, and he can't tell whether his change works.

The tests for the example `SessionStore` adapters (transcript storage backends) use `importorskip`, so they skip when the optional `[examples]` dependency group is missing. He installs it and reruns:

```bash
pip install -e '.[dev,examples]'
pytest tests/test_example_s3_session_store.py \
       tests/test_example_redis_session_store.py \
       tests/test_example_postgres_session_store.py -v
```

S3 and Redis have in-process mocks, `moto` and `fakeredis`, so Kenji can check his Redis change without a server. Postgres is live-only. The live end-to-end suites for all three backends skip unless the corresponding `SESSION_STORE_*` environment variables are set.